# Controlling tool use in the Claude Agent SDK

An agent built with the Claude Agent SDK acts by calling tools, and four options govern those calls. All of them go in the options object passed to `query()`, which is `Options` in TypeScript and `ClaudeAgentOptions` in Python. Every field in that object is optional.

The broadest of the four is `permissionMode` (TypeScript) or `permission_mode` (Python). It decides what the agent can do without approval. A session started with streaming input can switch modes while it runs, through `setPermissionMode()` on the object that `query()` returns in TypeScript, or `set_permission_mode()` on `ClaudeSDKClient` in Python.

The second option works on named tools. `allowedTools` (TypeScript) or `allowed_tools` (Python) lists the tool calls that are pre-approved. The list does not remove anything: a tool that is missing from it stays available to the agent.

```python
from claude_agent_sdk import ClaudeAgentOptions

options = ClaudeAgentOptions(
    model="claude-sonnet-5",
    allowed_tools=["Read", "Glob", "Grep"],
)
```

Here `Read`, `Glob` and `Grep` are approved in advance, and the agent's other tools remain available.

When the application itself should answer tool approval requests, it supplies a function of its own. That approval callback is passed as `canUseTool` in TypeScript and as `can_use_tool` in Python.

The fourth option, `sandbox`, addresses a different matter. Where the first three concern approval, `sandbox` controls sandbox behavior for tool execution. Its name is identical in TypeScript and Python. The TypeScript and Python SDK references describe it, and the Secure deployment guide gives the deployment context.